**`stop_reason: "max_tokens"` before any text**

`stop_reason: "max_tokens"` in a Claude Messages API response shows that the request used up its `max_tokens` allowance. On Claude Fable 5.2, thinking tokens count toward that allowance. When `max_tokens` is small, the response can stop right after a `thinking` block and contain no text at all. Two remedies exist: raise `max_tokens` so that thinking has room, or select a lower effort level, the setting that controls how deeply the model thinks.